Four groups organize the findings of a multi-agent pull request review. Problems that must be fixed before merge go under Critical Issues, those that should be fixed under Important Issues, and nice-to-have changes under Suggestions. What's good in the code is collected as Positive Observations. Claude is told to produce this summary after the review agents have completed, as a step in `/pr-review-toolkit:review-pr`, the review command of the PR Review Toolkit plugin.